**Q: Do the `mcp-server-dev` skills go into the detailed stuff, like auth and security, or only the high-level build steps?**

They cover the detail through reference files. Every skill in Anthropic's `mcp-server-dev` plugin, which helps design and build MCP servers, ships reference files for the parts that don't fit in its main instructions. Taken across the three skills (`build-mcp-server`, `build-mcp-app` and `build-mcpb`), those files deal with five topics: auth flows (DCR/CIMD), tool-description writing, widget templates, manifest schemas and security hardening. Both of the subjects you mention are on that list, with auth handled under the DCR/CIMD flows and security under hardening.